**Q: How does Claude Code Action tell a setup failure from a failure while Claude is running? Also, is it safe to rename the step ID in `action.yml`?**

In anthropics/claude-code-action, the catch block in `run.ts` checks `prepareCompleted` to work out whether an error came from the prepare phase (auth, permissions, trigger check, branch and comment creation) or from execution. The tracking comment shows a different message for each kind of failure.

Renaming the step ID takes a second edit. The outputs declared in `action.yml`, including `execution_file`, `branch_name` and `github_token`, reference `steps.run.outputs.*`. If you change the step ID, update the outputs section so those references match the new name.